Nadia, a QA engineer, has watched Claude Code repeat the same odd mistake across four days of work on one project. A report that shows only today's conversation would miss the pattern, and she doesn't want to file four separate reports.

The feedback dialog that `/feedback` opens in Claude Code lets her pick the amount of history before she submits. The default includes the current session only. She can widen it to the current session plus other sessions from the same project, reaching back either 24 hours or 7 days.

For a pattern spanning four days, Nadia chooses the 7-day range. For a one-off glitch, the default would be enough. Because a feedback report's conversation history includes code, the wider range means more of her project's sessions are part of what she submits.